**Q: In the Zoom plugin's full React example, what are the two `undefined` arguments passed to `useSession`?**

They stand for "no session password" and "use the default idle timeout". The complete `VideoCall` example in the Zoom plugin's React hooks reference (the `anthropics/knowledge-work-plugins` repository, under `partner-built/zoom-plugin`) takes three string props, `topic`, `token` and `userName`. It passes them to `useSession`, the `@zoom/videosdk-react` hook that manages a Zoom video session's lifecycle. The fourth and fifth positional arguments are the optional password and idle timeout, so the example fills them with `undefined` before supplying the options object:

```tsx
const { isInSession, isLoading, isError, error } = useSession(
  topic,
  token,
  userName,
  undefined, // no password
  undefined, // default idle timeout
  {
    disableVideo: false,
    disableAudio: false,
  }
);
```

Both `disableVideo` and `disableAudio` are set to `false` in that object.